"Mobile field diagnostics" appears third among the iOS Video SDK scenarios in the partner-built Zoom plugin of Anthropic's knowledge-work-plugins repository. In this scenario an iOS app sends real-time camera streams to an expert reviewer. The plugin adds metadata tagging on key media events, and it marks that tagging as optional.